The resolution date, as the matter-close skill defines it, is the date on which a litigation matter actually ended. The skill, which belongs to the litigation-legal plugin in Anthropic's claude-for-legal repository, gives three examples of the event that fixes this date: the settlement being executed, the order being issued, or the dismissal being filed. It is captured along with the resolution type, final exposure and lessons.